**We use our own encryption keys with Anthropic. I'm planning to automate credential updates on our Claude Tag Bundles through the API. Will that work?**

No. An organization that uses customer-managed encryption keys (CMEK) can't add or update a Bundle's credentials through the Claude Tag API, which is in beta for Claude Enterprise organizations only. The same restriction covers adding or updating domain entries, and it covers adding repositories or plugins.

Each of these requests is refused with status `400`, and `error.details.error_code` holds either `cmek_operation_unsupported` or `cmek_not_ruled_out`. The cause is your organization's encryption setup and not the shape of the request. Before you build the automation, ask your Anthropic account team what your organization can change.